# Decision guide: matching a Zoom SDK symptom to a fix

The troubleshooting table in the Zoom plugin's "SDK Logs & Troubleshooting" reference (in Anthropic's knowledge-work-plugins repository) pairs common Zoom SDK issues with possible causes and solutions. Find the symptom, then test the cause listed for it.

**The join fails.** Two causes are possible. If the signature is invalid, review JWT generation. The `exp` value should come roughly 10 seconds after `iat`, while `iat` itself may lie as much as 2 hours in the past. If the meeting is not found, confirm that the meeting number is right and that the meeting has not already ended.

**There is no audio or no video.** Permission may have been denied. Request microphone permission for audio, or camera permission for video, before joining.

**The video scales down.** The container may be too small. For 720p it needs to be at least 1280x720.

**A SharedArrayBuffer error appears.** Headers may be missing. Add COOP/COEP headers to the server.

**A DLL is not found.** Files may be missing. Copy all of the DLLs from the SDK bin folder.

**The SDK crashes.** ProGuard being enabled is the possible cause, and the solution is to disable ProGuard/R8 for Zoom SDK classes. On Android, the reference checks logcat for crashes with this command:

```
adb logcat -s ZoomSDK:V
```

It then puts these rules in `proguard-rules.pro`:

```
-keep class us.zoom.** { *; }
-keep interface us.zoom.** { *; }
```